The same question is sometimes listed on two prediction market platforms, and a user may want to see both listings next to each other. That side-by-side comparison is possible in Claude when the venues have been normalized behind a single interface, which is how Lukka Prediction Markets Data MCP presents venues such as Kalshi and Polymarket.